Support for `input_examples`, the optional tool definition field that gives Claude sample inputs, depends on the kind of tool. In the Claude API it works on user-defined tools, where the developer writes the `name`, `description` and `input_schema`. It also works on some, though not all, Anthropic-schema client tools, the category of client tools that are declared by a date-versioned `type`.